**Q: Do I need to request fallback credit when I use server-side fallback on the Claude API? I can't find a credit line anywhere in my response.**

You don't request it. With server-side fallback, the beta feature that retries a refused request on another model, the API applies fallback credit on your behalf.

The credit shows up in the cache counts. On the fallback attempt's entry in `usage.iterations` (the per-attempt usage record), it appears as cache reads where cache writes would otherwise be, so compare `cache_read_input_tokens` with `cache_creation_input_tokens`.

Finding none is possible. The credit can be zero, and a turn served by sticky routing, where the API skips the first model on a later turn, receives no fallback credit at all.